Renters using an apartment-hunting app can tap "Stop searching" while Claude is still checking listings one after another. The Java backend needs to quit at that moment, and the developer wonders whether some special shutdown call is required.

None is. The backend uses the tool runner from Claude's Java SDK (beta), which executes tool calls and yields each of Claude's messages as an iterable. A plain `break` statement ends the loop at any iteration, even when Claude has not yet finished calling tools. Here `runner` is a `BetaToolRunner`, and `searchCancelled()` is the app's own check:

```java
for (BetaMessage message : runner) {
    IO.println(message);
    if (searchCancelled()) {
        break;
    }
}
```

Without the `break`, the runner keeps going until Claude sends a message with no tool use, or until it reaches `.maxIterations()` if that limit was set.